**Adding role-specific denials without losing the base ones**

When a role policy on a Claude apps gateway adds `WebFetch` to `permissions.deny`, the denials already written in the `match: {}` catch-all policy stay in force, and the developer gets both sets. The gateway combines base and role values as a union here. The same treatment covers `permissions.ask`, `deniedModels`, `blockedMarketplaces`, `deniedMcpServers`, `disabledMcpjsonServers`, and the event-type arrays under `hooks`. Together these are the deny-lists and hook arrays of the `managed` block in `gateway.yaml`.